Load balancers and round-robin DNS in front of an SSH host need specific handling for Claude Desktop SSH remote sessions from Windows devices that use the OpenSSH client. They must direct every connection from a given device to one and the same machine. Such a device signs in at least twice whenever it connects or reconnects, and once more for each terminal, so a single session involves several sign-ins.